"What this memo is NOT" is a note in the output template of the legal-clinic memo skill, part of Anthropic's claude-for-legal repository. It opens with "This is a scaffold, not an analysis." The note says the educational value lives in the `[STUDENT ANALYSIS]` blocks, the prompts where the student applies the rule to the facts, and that filling them in is the work. It adds that a memo with those blocks still empty has not been written yet.